What may a developer's login page give to the app that opened it? A single-use code and nothing more, delivered solely through a redirect to a registered URI that reaches the app on the device. The URI must match exactly, with a local URI's port as the one exception, and the server behind an HTTPS URI drops the code and redirects to an error page if a browser opens it. With Sign in with Claude (beta), such a page acts as the app's OAuth server under RFC 8252.